A security engineer who is neither Owner nor Primary owner of the organization can't set up the step in which the company's own server approves or rejects prompts before Claude processes them. Those two roles are the only holders of `organization:manage`, and that permission gates the configuration. The organization also has to be a Claude Enterprise organization, since no other kind has access. The feature under these conditions is Inference hooks.